**The `relay authenticated` lines for our Claude Enterprise MCP tunnel name two routes, but we expected three. And one Helm pod isn't fully ready. What does each symptom point to?**

Those are separate cases in the connection check, which searches the tunnel client's log for `relay authenticated` (Anthropic accepted the connect token). A route name absent from those lines means you need to add that route. A Helm pod that stays under `2/2` in the `READY` column is handled with the troubleshooting steps for a rollout that doesn't finish. Two related outcomes are worth knowing. If the search prints nothing in the first seconds, repeat it. If `relay authenticated` still never shows up, use the steps for a tunnel client that never connects.